Before approving a new integration, an IT administrator wants an inventory: how many tools would it give Claude, what areas do they touch, and how can she recognize them by name?

The Pi Security plugin in the Claude marketplace lists 21 tools. Grouped by their names, they are:

- design reviews: 4
- findings: 2
- gatekeeper issues and pull requests: 4
- knowledge base: 1
- remediation plans: 3
- playbooks: 2
- report upload: 1
- threat models: 3
- `whoami`: 1

Recognizing them is simple, because 20 of the 21 names begin with the prefix `pi_`, as in `pi_findings_list` or `pi_knowledgebase_query`. The single exception is `whoami`. If she scanned the inventory only for names starting with `pi_`, she would count 20 and miss that one.